Getting a document into a vector store can involve splitting it into structured elements, chunking the content for retrieval and generating embeddings. A configurable pipeline covering those steps, with optional vision-language enrichment passes such as image and table descriptions applied to the partitioned elements, is what runs under the hood of Unstructured Transform, a document plugin listed in the Claude marketplace on claude.com.